A developer maintaining the back office of a freight-booking platform exports Access Transparency events from Anthropic's Activity Feed into a spreadsheet each week. She compares row counts between exports, hoping to notice if an old event ever vanishes or changes. Row counts miss edits, and a spreadsheet offers no cryptographic evidence either way.

Claude Platform's Access Transparency transparency log, currently in beta, replaces that workaround. It lets an organization verify cryptographically that no Access Transparency event was removed or altered once it was committed to the log. The Compliance API serves the two things needed: signed checkpoints, which are short statements committing to every log entry so far, and Merkle proofs, which are checked against those checkpoints. She verifies her events against a checkpoint, keeps that checkpoint somewhere durable, and on the next run checks that the newer log still extends it.